**Offline access: the app setting behind refresh tokens**

**Offline access** is the app setting that must be turned on before a Linked billing app (Claude Platform OAuth, beta) asks for the scope `billing:attribution offline_access`, which adds a refresh token. The basic scope is `billing:attribution`. How your back end bills determines whether you need the refresh token. Be aware that adding `offline_access` for a customer who has already linked makes a new connection, the tie between their Claude organization and your user profile, and the earlier connection is replaced.